**Console org here. I want a midday check on both tokens and spend since midnight UTC. Can one Anthropic endpoint give me both?**

You'll need two. For tokens, call the legacy `GET /v1/organizations/usage_report/messages` with `bucket_width=1h` or `bucket_width=1m`. It trails by about 30 minutes, and a bucket is listed only after it ends, so the current hour or minute is absent. Avoid `1d`, which ends at the last UTC midnight.

For dollars, the only same-day option is `GET /v1/organizations/analytics/cost` in the beta Usage and Cost Analytics API. It is complete up to the `data_refreshed_at` in its response, and data typically lands within 4 hours but can take 24. The legacy `cost_report` can't help, since it is daily and also stops at the last UTC midnight.